The IT manager at a game studio wants dynamic workflows disabled in Claude Code for everyone. His developers rely on the studio's LLM gateway, the service that forwards their model requests to a provider, so banning it is not an option. His current workaround is a chat message asking people not to run workflows.

The toggle on the Claude Code admin settings page doesn't cover his case: developers can still run dynamic workflows in sessions where `ANTHROPIC_BASE_URL` points at a gateway. The setting that fits is `disableWorkflows`, set to `true` in a managed settings file or MDM policy:

```json
{
  "disableWorkflows": true
}
```

If the studio delivers managed settings in more than one way, such as a file plus server-managed settings, he sets `disableWorkflows` in each of them.